A private Slack channel with its own Claude Tag bundle, inside a workspace that also has one, ends up with three layers of access: the baseline, the workspace bundle, and the channel bundle. A public channel beside it with no bundle of its own gets the first two layers. This is how bundles inherit downward through the scopes named **Slack**, workspace, and channel, with **Slack** supplying the baseline for every channel. Channels shared across workspaces in an Enterprise Grid differ, because channel and workspace bundles don't apply to them.